"Can either of these bots spend money or change my shop without a human?" asks the founder of a mattress company, before she lets her developer add AI helpers for buyers and for staff.

With Claude for commerce, an open-source reference blueprint that contains a shopping agent and a merchant agent, the developer can answer no for both, and can point to a structural reason in each case.

The shopping agent reaches store systems through one backend interface, and that interface contains no method for placing an order or moving money. It can fill a cart with a mattress and two pillows, but it then hands off to the company's own checkout.

The merchant agent is limited to staging. A listing update or price change that it proposes takes effect only after a person approves it outside the conversation; approval typed in chat does not count.